The "quick test" in the Zoom plugin's checklist for the Zoom Meeting SDK for Windows is a minimal message loop added to an app whose authentication times out. It handles Windows messages until `g_authenticated` is true and sleeps 100 milliseconds on each pass:

```cpp
while (!g_authenticated) {
    MSG msg;
    while (PeekMessage(&msg, NULL, 0, 0, PM_REMOVE)) {
        TranslateMessage(&msg);
        DispatchMessage(&msg);
    }
    std::this_thread::sleep_for(std::chrono::milliseconds(100));
}
```

If the `onAuthenticationReturn()` callback then fires, the missing message loop is confirmed as the cause. The plugin is in Anthropic's knowledge-work-plugins repository.